Housekeeping staff at a hotel chain text a bot about room status, and each message travels to Claude behind roughly 900 tokens of unchanging procedures. The developer is choosing among Claude Sonnet and Haiku models and wants the repeated part billed as a reuse.

Prompt caching does that through a `cache_control` marker, provided the prefix before the marker is long enough for the model:

- **512 tokens:** Claude Sonnet 5.6, Claude Sonnet 5.5, Claude Haiku 5.5 (check the prompt caching docs before relying on these values)
- **1024 tokens:** Claude Sonnet 5, Sonnet 4.6, Sonnet 4.5, Sonnet 4
- **2048 tokens:** Haiku 3.5
- **4096 tokens:** Haiku 4.5

Only the first group can cache the 900-token procedures. On the others the request succeeds and reports `cache_creation_input_tokens: 0`. Haiku 4.5 has the highest bar in the list, double that of Haiku 3.5.